How do you stop a hobby side project from eating both the budget and the throughput of a paying product? The developer of a garden-planning app faced this with an experimental plant-diary feature and wrote a counter that sleeps between Claude API calls and tallies costs in a spreadsheet.

Claude Platform handles both worries once the experiment has its own workspace, a separate section of the organization's API usage. Each workspace accepts two kinds of custom limit, meant to protect against overuse and keep resource distribution fair:

- **Spend limits** cap the workspace's monthly spending.
- **Rate limits** restrict requests per minute, input tokens per minute, or output tokens per minute.

Both can be set in the Claude Console, and both can only sit below the organization's limits. Spend limits aren't available for the default workspace on Claude Models on Google Cloud (Anthropic managed) or Claude Platform on AWS.